**Do I have to keep pasting spreadsheets and emails into Claude every time?**

*I use Claude daily, and half my time goes to copying in a spreadsheet or an email chain before I can ask anything. Is there a better way?*

Yes, and the feature is called connectors. A connector lets Claude reach the tool where your work is actually kept, such as the spreadsheet holding this quarter's numbers, the email thread in which a decision was made, or the tracker listing your team's deadlines. With the tool connected, you ask Claude about the real file or thread and skip the pasted copy. That also means a conversation doesn't have to begin from zero, because Claude can work directly with your actual information. Setting one up usually takes a sign-in and a permissions check.